Scaling a recipe from a 20-liter pilot batch to a full tank takes real care, so a craft brewery's assistant on Claude Sonnet 5.6 starts every chat at `high` effort. Writing the tap-list blurb afterward needs much less. The developer asks for the minimum change that eases off at that point.

Per-message effort, in beta on the Claude API, does it in three steps:

1. Append a message with `role: "system"`, empty `content`, and the new level in `output_config.effort`.
2. Send the `mid-conversation-output-config-2026-07-01` beta header.
3. Keep the top-level effort value exactly as it was, here `high`.

The appended entry looks like this:

```json
{"role": "system", "content": [], "output_config": {"effort": "low"}}
```

The third step matters for the prompt cache. The system message leaves the earlier conversation untouched, while a changed top-level value can invalidate all or part of the cache.